**Question:** Our PKI team issued something for the Claude Enterprise MCP tunnel at deploy time. Does it matter whether they handed over a whole CA or just one certificate when we move to a new CA?

**Answer:** It decides which procedure you follow, and your configuration shows which one you have.

- A certificate authority (CA) and its key appear as `caSecret` in Helm values or as `--ca-dir` on the Docker Compose `setup` service. Use "Replace your own CA".
- A server certificate appears as `serverCertSecret` in Helm values, with nothing on the Compose `setup` service. Use "Replace the CA of your server certificate".

Installs made with `kubectl apply` or Kustomize always take the server certificate procedure, and they follow its Helm steps.